**Q: Someone on my team said Claude can show how many of our recent Pine Labs payments are actually going through. Is that true?**

Yes. With Pine Labs Payments Assistant connected, Claude can check your transaction success rate over a recent window. The plugin is listed in the Claude marketplace and links Claude to your Pine Labs merchant account, so you ask for the figure in plain language and don't need to open a dashboard. Its tool list includes `get_merchant_success_rate`. The capability is described as covering a recent window of time, and, like the plugin's other reporting tools, it is read-only: it retrieves the data and explains it.